**Why a Claude API stream may pause during tool input**

Gaps between events in a Claude API stream can occur while the model is producing a tool's input. According to the Claude Cookbook RAG guide's evaluation (July 2, 2024, Claude 3-era models), the model emits one complete key-value pair at a time, which may delay the next event. The events affected hold partial JSON strings for the `input` field, unlike text deltas with their simple text updates. They are called `tool_use` deltas.